**Worked example: reviewing a project timeline with the Smartsheet connector**

A project lead wants to review a schedule kept in Smartsheet. She has added the Smartsheet connector from the Claude marketplace on claude.com, which lets users analyze and manage Smartsheet data by talking with Claude. Each part of her review corresponds to tools that the connector provides.

1. **Locating the schedule.** She does not remember where the sheet is stored. The `search` tool fits this request, as does a path through `list_workspaces`, then `browse_workspace`, then `browse_folder`.
2. **Getting an overview.** With the sheet found, she asks what it contains. The matching tool is `get_sheet_summary`.
3. **Analyzing the timeline.** She asks Claude to analyze the project timeline and to create a graph summarizing the sheet's information. The connector's listing names both requests as things a user can do through conversation.
4. **Checking a changed date.** One due date looks different from what she recalls. The `get_cell_history` tool concerns the history of a cell, and `get_sheet_version` concerns the version of the sheet.
5. **Looking at dashboards.** She asks which dashboards exist and then asks about one of them. The connector's two dashboard tools are `list_dashboards` and `get_dashboard`.

At the end she decides that the project's next phase needs its own workspace. The connector includes `create_workspace` for that request, the only step in this review that adds something to Smartsheet.